**A Claude Enterprise setup step with no undo**

Admins preparing a Claude Enterprise deployment should plan for one action they will not be able to take back: bringing all accounts on the company's email domain into the organization. That action is domain claiming. Because it is irreversible, the preparation belongs beforehand, which means verifying the domain, restricting organization creation on it, enforcing single sign-on, getting provisioning live, and warning members who already use personal Claude accounts under a work email.